A startup engineer named Owen gets two numbers for each test of his code-writing prompt: one from a model that judges whether the task was followed, and one from a parser check. He has been copying both into a sheet and wants a single figure per test case.

The Claude Academy course "Claude with Google Cloud's Vertex AI" merges the model grader score and the code grader score with a simple average, computed in Python inside the `run_test_case` function:

```python
model_grade = grade_by_model(test_case, output)
model_score = model_grade["score"]
syntax_score = grade_syntax(output, test_case)

score = (model_score + syntax_score) / 2
```

Here `grade_by_model` is the model grader, and its number is read from the `"score"` key. The `grade_syntax` function is the code grader, returning 10 when the output parses and 0 when it fails. Note that `grade_by_model` takes the test case first, while `grade_syntax` takes the output first.